`claude-opus-5-6`, the ID of Claude Opus 5.6, is the model to pick by default when configuring an advisor in Claude Managed Agents (beta). An advisor is the model a session's primary thread consults mid-turn. Claude Opus 5.6 belongs to the redacted kind: the agent reads the advice on the server side, while the client application is shown only `[{"type": "redacted"}]` in place of the text.